When Claude runs a shell command for software development in Claude Desktop on Claude for Government, that command can execute directly on the workstation's operating system with the signed-in user's account, with no virtual machine in between. This happens in Code, one of the app's three modes alongside Chat and Cowork. Code sessions rely on the copy of Claude Code built into the desktop application and run locally, unlike the VM-isolated commands in Chat and Cowork.